The partition step of Unstructured Transform, a Claude marketplace plugin that turns documents into AI-ready data, splits a document into structured elements. Those elements are titles, paragraphs, tables, lists and images, and they come with layout and page metadata. Partitioning is the first step listed in the plugin's configurable pipeline, ahead of optional vision-language enrichment, chunking for retrieval and embedding generation.